When `claude --cloud` can't upload your repository because of a bundle requirement, such as the git version or checkout layout it needs on macOS, Linux, and WSL, you can skip the upload altogether, provided the repository is on GitHub. The goal is to have the Claude Code cloud session clone from GitHub. Getting there takes a pushed branch, a new start of the session, and, before that restart, the Claude GitHub App installed on the repository.